**Meeting minutes: preparing a computer-use eval for hill-climbing**

*Topic:* setup for tuning our Claude computer-use agent with the Claude API `/claude-api hillclimb` workflow, which repeats a cycle of running the eval, reading failures and changing the code.

**1. Which score do we publish?** One proposal was to report the average over all cases. It was rejected. The analyzer reads transcripts in order to suggest changes, and fixing the cases it reads is its job. Improvement on those cases is therefore overfit. *Decision:* the reported figure comes only from cases the analyzer has never opened.

**2. How elaborate should the split be?** The number of prompts determines the structure, and the rule is to take the lightest one that still yields a trustworthy held-out number. The default is train and test. A third validation slice is optional for large sets of roughly 150 or more cases. A small set is not split, and its per-round scores are labelled directional. *Decision:* with 60 cases we use train and test, drawn at random and stratified by `tags[0]`.

**3. What do reviewers look at?** A path such as `v1/out/step_4.png` tells a reviewer nothing about what was on screen. People checking a case need the screenshots themselves, and the same holds for input images, PDFs, generated HTML, SVG or plots, and files the model wrote. *Decision:* the runner attaches every screenshot.

**4. What if only the lite report is built?** It renders no attachments and no fenced rich-content blocks, and provides a link to each trace file. *Noted:* reviewers and the analyzer then open the attached files directly from their `ref` paths.